If the same Model Context Protocol (MCP) server is set up both as a claude.ai connector and in local configuration, Claude Code uses the local config. That precedence came from version 2.1.84, dated March 26, 2026, which started deduplicating MCP servers that appeared in both places rather than keeping the two entries.